# Worked example: fetching Message Batch results on AWS and on Google Cloud

A team runs Message Batches, which are groups of Claude requests, on two platforms and writes a download script for each. Both scripts call the Retrieve Message Batch results endpoint from the beta API reference.

For Claude Platform on AWS, the script signs the call with AWS SigV4. It supplies an access key pair, a session token in `x-amz-security-token`, and the workspace in the `anthropic-workspace-id` header:

```bash
curl https://aws-external-anthropic.$AWS_REGION.api.aws/v1/messages/batches/$MESSAGE_BATCH_ID/results \
    -H 'anthropic-version: 2026-10-21' \
    --aws-sigv4 "aws:amz:$AWS_REGION:aws-external-anthropic" \
    --user "$AWS_ACCESS_KEY_ID:$AWS_SECRET_ACCESS_KEY" \
    -H "x-amz-security-token: $AWS_SESSION_TOKEN" \
    -H "anthropic-workspace-id: $ANTHROPIC_AWS_WORKSPACE_ID"
```

For Google Cloud (Anthropic managed), the workspace moves out of the headers and into the URL, after the project and `locations/global`. Authentication uses a gcloud access token as the bearer value:

```bash
curl https://claude.googleapis.com/v1/projects/$ANTHROPIC_GOOGLE_CLOUD_PROJECT/locations/global/workspaces/$ANTHROPIC_GOOGLE_CLOUD_WORKSPACE_ID/invoke/v1/messages/batches/$MESSAGE_BATCH_ID/results \
    -H 'anthropic-version: 2026-10-21' \
    -H "Authorization: Bearer $(gcloud auth application-default print-access-token)"
```

The team's parser reads the returned `.jsonl` file line by line. Each line is its own JSON object and holds the result of one request. `BetaMessageBatchIndividualResponse` is the type of such a line, so the parser applies it once per line and never to the full response.

Before parsing, the scripts check the HTTP status. On a 400 they log `error.details.error_code` from the response body, for which the endpoint lists `claude_code_key_creator_not_member`, `cmek_key_disabled` and `organization_on_hold`. They also handle other failures, because any method can return the general HTTP errors.